**Which headers a model-listing request can carry**

Wei is describing an HTTP call in a low-code automation tool, and its form asks him to declare every header the request may send and whether each one is mandatory. The call fetches the list of Claude models.

For the Claude API's List Models endpoint, `GET /v1/models`, there are two headers to declare, `anthropic-version` and `anthropic-workspace-id`. Each takes a string, and each is optional, so Wei leaves the mandatory box unticked for both. A request that sets the version header and passes the API key as a bearer token in the `Authorization` header looks like this:

```bash
curl https://api.anthropic.com/v1/models \
    -H 'anthropic-version: 2026-10-21' \
    -H "Authorization: Bearer $ANTHROPIC_API_KEY"
```

That call leaves `anthropic-workspace-id` out. Wei keeps a field for it in the form, spelled exactly that way, so the tool can send it when a value is supplied.